To predict which logins it can edit, a theater box office's script keeps a list of four type names and treats any match as editable. A new `basic` login for the seating system matches, and the edit still fails.

Type alone doesn't settle it in the Claude Tag API (beta, Claude Enterprise organizations only). A credential in a Claude Tag Bundle is also read-only when Claude can't use it because it's waiting for approval or isn't enabled in claude.ai. This holds even for `bearer`, `basic`, `gcp_service_account_key` and `oauth2_jwt_bearer`, the types that the API can add. An update or delete then returns `400` with `credential_read_only`.

The script should drop its type list and test the credential's `read_only` field. The developer should open claude.ai to see whether the seating login is awaiting approval or isn't enabled.